**How to Draft Section 8.3.4 of a Protocol from the anthropics/healthcare Template**

FDA-Clinical-Protocol-Template.md, part of the clinical-trial-protocol skill in Anthropic's anthropics/healthcare repository, titles its section 8.3.4 "Time Period and Frequency for Event Assessment and Follow-Up." These steps follow its instructions.

1. Describe how adverse events (AEs) and serious adverse events (SAEs) will be identified and followed until they are resolved or considered stable.
2. Specify recording and follow-up procedures, including the assessment tools used to monitor AEs, and keep them consistent with Section 8.2, Safety and Other Assessments.
3. Give the duration of follow-up after an event appears. The template's examples are 1 week and 2 months.
4. Name the AEs that will be collected as solicited events. A solicited AE is one specifically asked about, as in "Have you noticed any dry mouth since you started the study medication?"
5. Explain how unsolicited events will be captured. These occur without any prompting, or in reply to a general question about whether the participant has noticed anything different since starting the study.
6. Design reporting and data collection so that one event is not captured twice, as both solicited and unsolicited.
7. State the collection period (the template's example is Days 0-28) and how long SAEs are collected, which is usually through the entire study.

The template's customizable example text supplies one possible window. A named role or person records all reportable events with start dates any time after informed consent is obtained, until 7 days (non-serious AEs) or 30 days (SAEs) after the last day of study participation. In that example the investigator asks at each visit about AEs and SAEs since the last visit, and events are followed until resolution or stabilization.